Before planning next quarter's work, an engineering manager wants a complete list of the official optional add-ons to the Model Context Protocol (MCP) that her team's client could adopt. So far she has only scattered notes from meetings.

The MCP Extension Support Matrix, a community-maintained table in the Model Context Protocol docs, tracks six official extensions:

- MCP Apps, for interactive HTML interfaces in the conversation
- OAuth Client Credentials, for machine-to-machine auth
- Enterprise-Managed Authorization, for centralized access control via an enterprise identity provider
- Skills over MCP, for discovering and reading skills
- Tasks, for asynchronous long-running operations
- Events, for subscribing to upstream events

She can plan each one separately, because every extension is opt-in and takes effect only when client and server both declare it in the `extensions` field of their capabilities.